**GoodMem plugin: slash commands**

The GoodMem plugin, which provides AI agents with memory infrastructure and is listed in the Claude plugin marketplace, has three slash commands:

```
/goodmem:help
/goodmem:mcp
/goodmem:python
```

`/goodmem:help` gives setup guidance. `/goodmem:mcp` brings up the full reference for the plugin's MCP (Model Context Protocol) tools, and `/goodmem:python` shows the documentation for the GoodMem Python SDK.